"Decide what each score would change" is lesson 39 of AI Fluency for Scientists (beta) on Claude Academy, and it takes 3 minutes. It teaches that a benchmark result is only useful if it changes what you do. Learners decide in advance what a better result would change and write that down as a rule. When a new model comes out, they rerun the benchmark and let the rule tell them what to do.